**`guide.ipynb` in the Claude Cookbooks Capabilities guides**

`guide.ipynb` is the file that holds the instructions for each Capabilities guide in the Claude Cookbooks. A developer gets started by navigating to the directory of the desired guide and following what that file says. Every guide is self-contained: it includes all the code, data, and evaluation scripts needed to reproduce its examples and experiments.